**What are the horizontal lanes and little marks in the Console session viewer for?**

You're looking at the timeline minimap, a zoomable overview of how activity in a Claude Managed Agents (beta) session unfolded over time. In a multiagent session, each thread gets a lane of its own. The minimap also works as navigation. Select a lane and the viewer shows that thread; select a mark and it jumps to the event that the mark stands for. Zooming in helps when you want to pick out a single moment of a session. The minimap is part of the Claude Console session viewer, which is open to Developers and Admins only.